While creating a workspace for a university's internal course-catalog tool, an admin finds that the safeguards option won't respond to clicks. He considers creating the workspace anyway and sorting it out afterward.

The right move depends on the organization. For Enterprise Frontier Safeguards (EFS, in beta) on Claude Models on Google Cloud (Anthropic managed), an organization with a Legacy Zero Data Retention (ZDR) arrangement shouldn't create the workspace if the **Enterprise Frontier Safeguards** card isn't selectable at creation. The Claude Console doesn't allow that card on an existing **Legacy ZDR** workspace. Without Legacy ZDR, he can create the workspace and select the card on the Data retention page.

In the Legacy ZDR case, or if the card is also unavailable on the Data retention page, check that the bucket passed **Test setup**. If the test passed, contact your Anthropic account team.